**I'm new to the Claude API. Why would zero data retention be possible for some features and not others?**

It comes down to whether the feature has to store anything. Claude API features differ in their storage needs. One that can do its job without keeping customer prompts or responses might be eligible for zero data retention (ZDR). The word "might" matters: needing no storage makes eligibility possible without guaranteeing it, and Anthropic's feature eligibility table shows what each arrangement actually covers.

Other features cannot function without storing data. For those, Anthropic designs for the smallest retention footprint possible and keeps only what is technically necessary to make the feature work.